"Only people in its SCIM directory", an option that limits an identity provider to the people its synced directory lists, matches users by email address. The address a person uses in Claude must be the one in the directory. Differences in letter case are ignored, but another alias for the same mailbox, such as j.doe@ for jane.doe@, doesn't match. The option comes with split domains, a beta feature for Claude parent organizations enrolled in centralized management, on Enterprise plans and Claude Platform.